**Reference: five Asana AI features that use Claude**

Asana AI is the AI offering of Asana, an enterprise work management platform. Anthropic's customer story on Asana lists five key features that use Claude, and presents them as examples among several. The features are integrated into Asana's interface, so users can work with Claude without disrupting their workflows.

| Feature | What it does |
|---|---|
| Smart workflows built with AI Studio | Lets a team build workflows with AI agents and pass off its busy work |
| Smart goals | Helps draft more effective goals and standardize them across an entire organization |
| Smart chat | Surfaces insights and recommendations across work and tools so that teams can action work faster |
| Smart status | Automatically drafts status updates that identify risks, roadblocks and open questions |
| Smart summaries | Helps users keep up with work and gives proactive insights on their most important initiatives |

Two of these features both report on work in progress, and their stated scopes differ. Smart status covers projects, portfolios and goals. Smart summaries covers tasks, projects or portfolios. Goals therefore appear only in the description of Smart status, and tasks only in the description of Smart summaries.

Drafting is the stated job of two features as well. Smart goals drafts goals, and Smart status drafts updates. Smart workflows is the one feature of the five whose description mentions AI agents, and it is the one tied to AI Studio.